With a Cowork session ID in hand and the company's admin key in an environment variable, a hotel group's developer tries to read the conversation from the terminal and gets 403 Forbidden.

The key type is the problem. The Compliance API's session endpoints, available only to Claude Enterprise organizations, reject Admin API keys (`sk-ant-admin01-...`). A transcript of a local session, one run on a user's machine, is fetched with a Compliance Access Key that has the `read:compliance_user_data` scope:

```bash
curl --fail-with-body -sS \
  "https://api.anthropic.com/v1/compliance/apps/sessions/local/clls_01HxKpLmNoPqRsTuVwXyZaBc/messages" \
  -H "x-api-key: $ANTHROPIC_COMPLIANCE_ACCESS_KEY" \
  -H "anthropic-version: 2026-10-21"
```

The JSON response has three top-level parts. `session` is an envelope of type `compliance_local_session` describing the session. `data` is a paginated array of `compliance_local_session_message` objects, one for each message. `next_page` holds the cursor for the following page and is `null` at the end.